Say an internal host serves an MCP server and an unauthenticated metrics endpoint on the same port. Pointing a Claude Enterprise MCP tunnel at that host and port exposes the metrics path too, because every path there becomes reachable. Either require authentication on it or move it to a port the tunnel doesn't forward to, and treat health endpoints and MCP servers without sign-in the same way. Only OAuth metadata, token, or registration endpoints may remain open alongside. The element that exposes all paths on an internal host and port is the route.